Any integration that calls the Compliance API's Security posture endpoint will start receiving 404 for your organization once the Security posture page in claude.ai is disabled, and it keeps receiving 404 until someone turns the page on again. Keep this in mind before opening the actions menu at the end of the page's header row, where the option that causes it appears as **Turn off Security Center**.